An administrator who wants to find the random identifier that Claude Desktop on third-party (3P) assigns to a device and OS user account should open the app's application-data directory, for example `~/.config/Claude-3p/` on Linux. The identifier carries neither a name nor an email address, although Anthropic can link it to an account or its organization if a person signs in to Claude or Claude Console from the app. The file that stores it is called `ant-did`.